**Worked example: a drug discovery consortium seeks credits from Anthropic's AI for Science Program**

Dr. Osei coordinates a dozen academic researchers who apply generative AI to drug discovery. She wants free Claude API credits from the AI for Science Program, and her group has a prototype to build this week.

**Getting access.** She creates a Claude Console account, which opens API access to the Claude model family immediately. Neither a message to Anthropic nor acceptance into the program is needed for this step.

**Choosing who applies.** Instead of a dozen separate submissions, she uses a single account to represent the entire consortium, as Anthropic recommends for programs with multiple researchers and collaborators.

**Applying.** She completes the online application form with details about the team and the research project.

**Bridging the wait.** Submissions are evaluated on the first Monday of each month, and her form goes in mid-month. The prototype cannot wait for the next evaluation date, so the consortium purchases API credits for the interim, which the application does not prevent.

**If the application is approved.** Anthropic applies up to $20,000 in API credits to the account for a 6-month period, allocated to one organization ID. Dr. Osei can then divide the credits among her researchers, bring in a new collaborator or remove one who leaves, follow usage across the team and check that the work complies with Anthropic's policies.